**Lab exercise: run and stop a polling worker on your Mac (Python SDK, Claude Managed Agents beta)**

In this lab you run an always-on self-hosted worker, a long-lived process that polls the work queue continuously. It sends only outbound HTTPS requests, so your laptop needs no endpoint that Anthropic can reach.

**Part 1: prepare the directory.** The working directory has to exist before the worker starts, and the worker's user needs write access to it. The usual `/workspace` is unavailable on macOS, where the root volume is read-only and `mkdir` can't create it. Create `~/workspace`, then run `echo ~/workspace` and copy the full path. The SDK doesn't expand `~`, so pass the printed path. The code below assumes that it printed `/Users/sam/workspace`.

**Part 2: start the worker.** Export `ANTHROPIC_ENVIRONMENT_KEY` and `ANTHROPIC_ENVIRONMENT_ID`. The environment key is the worker's credential.

```python
import asyncio
import contextlib
import os
import signal
from anthropic import AsyncAnthropic
from anthropic.lib.environments import EnvironmentWorker


async def main() -> None:
    environment_key = os.environ["ANTHROPIC_ENVIRONMENT_KEY"]
    environment_id = os.environ["ANTHROPIC_ENVIRONMENT_ID"]
    async with AsyncAnthropic(auth_token=environment_key) as client:
        worker = EnvironmentWorker(
            client,
            environment_id=environment_id,
            environment_key=environment_key,
            workdir="/Users/sam/workspace",
        )
        task = asyncio.create_task(worker.run())
        loop = asyncio.get_running_loop()
        for signum in (signal.SIGINT, signal.SIGTERM):
            loop.add_signal_handler(signum, task.cancel)
        with contextlib.suppress(asyncio.CancelledError):
            await task


asyncio.run(main())
```

**Part 3: stop it.** Press Ctrl+C to send SIGINT. The handler cancels the task and does not kill the process, which gives the worker the chance to stop its in-flight work item and upload changed memory files before exiting.

**Check your understanding.** How many times is the key passed? Twice: as `auth_token` on the client and as `environment_key` on the worker. Why suppress `asyncio.CancelledError`? Cancellation is the intended way for this task to end.